**Pilot plan: a four-week trial of a Claude agent for release notes**

**Week 1: measure the prompts.** Our old token figures came from Claude Sonnet 4.6 and cannot be reused. Claude 4.7 and later models, and Claude Mythos Preview (`claude-mythos-preview`), use a newer tokenizer that produces approximately 30 percent more tokens for the same text than earlier models. Language and content type also change the count, so we won't simply multiply by 1.3. We will run sample requests through Token counting, once for each candidate model's ID.

**Week 2: set a baseline.** Claude Opus 5.6 is the recommended starting model for most workloads. We record how many release notes are completed and what each one costs.

**Week 3: try cheaper configurations.** First a lower effort level on Claude Opus 5.6, then the lower-cost models Claude Sonnet 5.6 and Claude Haiku 5.5. The comparison metric is cost per completed task.

**Week 4: check capacity and spend.** The Claude API limits how many requests we can make according to usage tier. Start gives entry-level limits, Build raises them for growing applications, and Scale offers the highest standard limits, for production workloads. We expect to stay well below Scale; going past it would mean contacting Anthropic's sales team.

**Accounting note.** Charges reflect actual monthly usage and are paid in USD, by credit card or invoice. The pilot owner reads usage tracking in the Claude Console each Friday.